# What the prefix check covers, and what lies outside it

A `thinking` block replayed to the Claude API may face the *prefix check*, which asks whether the conversation before the block is unchanged. Claude Fable 5.1 runs it. Claude Opus 5.5 stands beside Claude Fable 5.1 rather than under it: every prefix-check rule for one holds for the other, and they differ in which models read whose blocks. Claude Sonnet 5.5 runs the check as well.

The `prefix_mismatch_behavior` setting decides what an edit costs. Observations on Claude Opus 5.5 (2026-09-23) and Claude Sonnet 5.5 (2026-09-29) agreed:

| Setting | Result of an edited history |
|---|---|
| `"error"` | 400 |
| `"drop_block"` | block dropped, reason `prefix_binding_mismatch` |
| unset | `thinking_mismatch_allowed` entry |

The check needs something to compare. Consider a conversation that ran six turns on Claude Opus 5 and then moved to Claude Fable 5.1. The move requires nothing from the client. The Claude Opus 5 blocks hold no conversation record for Claude Fable 5.1 to compare, so rewriting the first message does not invalidate them. The blocks at risk are those that Claude Fable 5.1 produced from turn seven on.

Two other drop reasons have nothing to do with edits. `model_binding_mismatch` means the current model cannot read blocks from the model that produced them. `organization_binding_mismatch` means a Claude Sonnet 5.5 block arrived from an account that neither produced it nor is linked to the producer. Of the three reasons, only `prefix_binding_mismatch` points to changed history.